Viktor finished the installation prompts on GitHub, returned to Claude's admin panel to turn on automated reviews for his agency's client projects, and saw that several repositories were missing. No Claude setting seems to bring them back.

He is setting up Code Review for Claude Code, which reaches repositories through the Claude GitHub App. Which repositories the App can access is managed on GitHub's side, so the first check happens there. Viktor opens his GitHub organization's settings, finds the Claude GitHub App under **Installed GitHub Apps**, and checks whether it has access to all repositories or only selected ones. If it's limited to selected ones, he confirms that the missing projects are among them.

Code Review is available on Team and Enterprise plans and isn't available for organizations with zero data retention enabled.